**Why new Access Transparency events can look uncovered by the log**

When newly served Access Transparency events seem to fall outside an organization's transparency log (a beta feature of Anthropic's Compliance API), one possible cause is an out-of-date view of the log's size. The log publishes a fresh signed statement whenever it grows, and an older copy reports a tree size that misses the latest entries. The remedy is to fetch that statement anew and never serve it from a cache. The statement is the checkpoint, read with `GET /v1/compliance/transparency_log/checkpoint` and delivered with `Cache-Control: private, no-store`.